While reviewing a pull request, Dmitri sees that a teammate changed a Claude Code deny rule from `Bash` to `Bash(*)`. The teammate hoped the shell tool would stay visible to Claude while every command was refused.

The edit changes nothing. In Claude Code permission rules, `Bash(*)` is equivalent to `Bash`, and both match all Bash commands. Used as a deny rule, either form removes the Bash tool from Claude's context. This setting has the same effect as the old one:

```json
{
  "permissions": {
    "deny": ["Bash(*)"]
  }
}
```

To keep the tool available and refuse only certain commands, the team needs a scoped deny rule such as `Bash(rm *)`. A scoped rule leaves Bash in place and blocks matching calls when Claude attempts them.